Going from an idea to a TV campaign can be split between Claude and the advertiser. Claude drafts four parts (budget, schedule, audiences and channels) and attaches the creatives, while reviewing and deciding when to publish stay with the advertiser. A sample request asks for a $200/day retargeting campaign aimed at California site visitors and optimized for purchases. This workflow and its example come from the Claude marketplace listing for Vibe.co, a streaming TV advertising platform.